**Q: I came across something called Saypage while browsing add-ons for Claude. What is it, and what comes with it?**

Saypage is a plugin listed in the Claude marketplace at claude.com/marketplace/plugins/saypage, where an "Add to Claude" button lets you add it. The plugin has two kinds of parts. One is a connector, also named Saypage, that connects to api.saypage.ai. The other is a set of skills for Instagram content and marketing, which cover jobs such as building carousels, answering comments, planning a week of posts, writing captions and direct messages, and reviewing keyword funnels. Its listing also describes building and hosting web pages on your own saypage.page address.